**What a Claude Code skill is**

The claude-code-setup plugin, published in the anthropics/claude-plugins-official repository, contains a skill called claude-automation-recommender. Among that skill's files is a skills reference, which defines a Claude Code skill as packaged expertise with workflows, reference materials and best practices.

A skill that belongs to one project lives in its own directory, and its instructions sit at `.claude/skills/<name>/SKILL.md`. That file holds the main instructions and is the one the reference marks as required. The directory can carry supporting material as well. For a skill named `my-skill`, the reference's layout looks like this:

- `.claude/skills/my-skill/SKILL.md`: main instructions (required)
- `.claude/skills/my-skill/template.yaml`: a template to apply
- `.claude/skills/my-skill/scripts/validate.sh`: a script to run
- `.claude/skills/my-skill/examples/`: reference examples

Two routes lead to a skill running. Claude can invoke it automatically when it is relevant to the work, or a user can call it directly by typing a slash and its name, in the form `/skill-name`. Not every skill has to be written by hand: some come pre-built in official plugins, which are installed with `/plugin install`.

The reference also limits what its own lists claim. It says of the skills it names, "These are common patterns," and it directs Claude to use web search to find skill ideas specific to the tools and frameworks of the codebase at hand.